The Claude Agent SDK is a collection of tools from Anthropic that helps developers build agents on top of Claude Code. Spotify is one company that has used it: in July 2025 it integrated the SDK into its Fleet Management infrastructure, the framework it uses to apply code changes across many repositories, and ran it as a background coding agent that goes from a natural language prompt to a merged pull request.